**My event stream closes whenever the session pauses**

*I copied the first example from the hosted Session event stream guide for our self-hosted Claude Managed Agents server. It quits mid-task. Why?*

That example closes the stream at any pause. On a self-hosted server, start from a loop that keeps reading when a `session.status_idle` event has `stop_reason.type` equal to `requires_action`, meaning the session paused for a tool call. In Python:

```python
import os

from anthropic import Anthropic

client = Anthropic()
session_id = os.environ["SESSION_ID"]

with client.beta.sessions.events.stream(session_id) as stream:
    client.beta.sessions.events.send(
        session_id,
        events=[
            {
                "type": "user.message",
                "content": [
                    {"type": "text", "text": "Summarize what you did in one sentence."}
                ],
            },
        ],
    )

    for event in stream:
        match event.type:
            case "agent.message":
                for block in event.content:
                    if block.type == "text":
                        print(block.text, end="")
            case "session.error":
                error_message = event.error.message if event.error else "unknown"
                print(f"\n[Error: {error_message}]")
            case "session.status_idle":
                if event.stop_reason.type != "requires_action":
                    break
            case "session.status_terminated":
                break
```

Run it once the session is idle. It doesn't reconnect or answer custom tool calls.